**`/usage-credits` for the 1M context variant**

`/usage-credits`, where Claude Code's `Usage credits required for 1M context` message names it, turns on metered billing for the 1M variant on Pro, Max, and Ultra. On Team and Enterprise, it requests usage credits from your admin. This step applies when you explicitly selected a `[1m]` model. After credits are on, restart Claude Code or start a new session, whichever the message says; until you do, the session remains at the standard context limit.